**`monitor_batch`: a polling helper for the Message Batches API**

`monitor_batch` is a helper function defined in the Claude Cookbook's Python batch processing tutorial (October 8, 2024) to watch a batch on Anthropic's Message Batches API. Inside a `while True` loop it calls `client.beta.messages.batches.retrieve(batch_id)`. If `processing_status` equals `"ended"`, the function returns the batch object. Otherwise it pauses with `time.sleep(polling_interval)` and tries again. The `polling_interval` parameter defaults to 5 seconds.

```python
import time
import anthropic

client = anthropic.Anthropic()

def monitor_batch(batch_id, polling_interval=5):
    while True:
        batch_update = client.beta.messages.batches.retrieve(batch_id)
        batch_update_status = batch_update.processing_status
        print(batch_update)
        print(f"Status: {batch_update_status}")
        if batch_update_status == "ended":
            return batch_update
        time.sleep(polling_interval)
```